**Q: I added my gateway under `agent_identity` in the self-hosted Claude Managed Agents settings file. That's the only place it has to appear, right?**

There's a second place: the receiver's hostname must also be listed in `mcp.allowed_hostnames`. The receiver is the MCP server or gateway that checks your agents' signed tokens. Compare your `agent_identity` section with this shape:

```yaml
agent_identity:
  issuer: https://agents.example.com
  key_file: /run/cma-server/agent-identity/signing-key.pem
  direct:
    audiences:
      - audience: https://mcp-gateway.example.com
        urls:
          - https://mcp-gateway.example.com
```

`issuer` is the URL where you publish the public keys, and `key_file` is the signing key's path. In `direct.audiences`, every `audience` identifies a single receiver as an `https://` URL. The `urls` beneath it are URL prefixes of the MCP servers that can receive a token for that audience.